How to reach a server and which of its tools are on are answered in two separate arrays when a Messages API request uses Claude's beta MCP connector for remote Model Context Protocol (MCP) servers. The address, name and token go in `mcp_servers`, with `"type": "url"`; the current format puts no `tool_configuration` there. Tool settings go in `tools`, in an object that repeats the server's `name` as `mcp_server_name`. That object is the MCPToolset, marked `"type": "mcp_toolset"`.

```json
{
  "mcp_servers": [
    {
      "type": "url",
      "url": "https://mcp.example.com/sse",
      "name": "tracker",
      "authorization_token": "YOUR_TOKEN"
    }
  ],
  "tools": [
    {
      "type": "mcp_toolset",
      "mcp_server_name": "tracker",
      "default_config": {"enabled": false}
    }
  ]
}
```